**Q: I have a working tool written with the MCP Python SDK. What's the minimum I need to change so it reports progress to Claude Code?**

Three changes let the tool send progress updates, the short messages that say how far along it is and keep Claude Code from timing out the call:

1. Start the function with `async def` instead of `def`, so the tool can send updates while the function is still running.
2. Import `Context` and add the parameter `ctx: Context`, which gives the tool a way to send updates.
3. Call `await ctx.report_progress(...)` whenever the tool finishes part of its work. Pass a number that shows how much is done so far and goes up every time.

The import for the second step is:

```python
from mcp.server.mcpserver import Context
```